**What goes in the columns of the scoring sheet?**

A language-learning app uses Claude to correct learners' Spanish sentences. Its developer has run two Claude models over the same batch of real submissions, using the app's own prompts, and now stares at an empty spreadsheet, unsure what to score.

Comparing Claude models on an application's own prompts and data calls for three measures:

- **Accuracy of responses:** did the model find the actual grammar error and fix it properly?
- **Response quality:** is the explanation one that the app would want to show a learner?
- **Handling of edge cases:** what happens with slang, mixed languages or a sentence that has no error at all?

Each measure becomes a column, filled in for both models. With those results in hand, the developer moves to the final step of the decision, weighing performance against cost.